The founder of a tutoring startup is comparing language models and asks what another education company looked for when it ran the same comparison.

Praxis AI, which builds digital twins of professors (virtual teaching assistants for college students), tested several models before choosing Claude. In Anthropic's case study, Praxis CEO David James Clarke IV said, "When we tested different models, Claude stood out for its ability to maintain context and provide nuanced, educational responses." The model Praxis switched its default to was Claude 3.5 Sonnet, accessed through Amazon Bedrock. The case study names a second factor: the ability to anonymize student information while still delivering personalized support was crucial for maintaining academic integrity. Clarke's judgment reflects Praxis's own testing, and it gives the founder two qualities to check, context retention and educational nuance.